Grant writers at a conservation nonprofit want an assistant that gathers recent funding figures and then works out averages by region. The developer has been running two separate Claude API requests and pasting the output of the first into the second.

Anthropic-provided tools are built to work together, and several can be listed in one `tools` array. Common agent patterns pair tools that handle complementary stages of a workflow: one gathers or discovers, and another processes or acts. Here web search gathers and code execution processes. The usual pairings are starting points that can be mixed, so web fetch can join them when full pages are needed. Only the `tools` array of the request is shown:

```json
{
  "tools": [
    { "type": "web_search_20260209", "name": "web_search" },
    { "type": "web_fetch_20260209", "name": "web_fetch" },
    { "type": "code_execution_20260521", "name": "code_execution" }
  ]
}
```